**Raising the cap is refused, and only removal restarts work**

Ordinarily a Claude Managed Agents (beta) session paused by its budget resumes after a change to the cap. That route closes once a model without a list price shows up in the session's usage: spend is no longer measurable, so the change is rejected. Taking the budget off with `"budget": null` gets the session going again, though it cannot be given a new budget afterward. A session in this situation can show the `stop_reason` `budget_reached`.